Registering an AWS KMS key from a shell on Claude Platform on AWS takes five environment variables in this curl command: `AWS_REGION`, `AWS_ACCESS_KEY_ID`, `AWS_SECRET_ACCESS_KEY`, `AWS_SESSION_TOKEN` and `ANTHROPIC_AWS_WORKSPACE_ID`.

```bash
curl https://aws-external-anthropic.$AWS_REGION.api.aws/v1/organizations/external_keys \
    -H 'Content-Type: application/json' \
    -H 'anthropic-version: 2026-10-21' \
    --aws-sigv4 "aws:amz:$AWS_REGION:aws-external-anthropic" \
    --user "$AWS_ACCESS_KEY_ID:$AWS_SECRET_ACCESS_KEY" \
    -H "x-amz-security-token: $AWS_SESSION_TOKEN" \
    -H "anthropic-workspace-id: $ANTHROPIC_AWS_WORKSPACE_ID" \
    -d '{
          "provider_config": {
            "kms_arn": "arn:aws:kms:us-east-1:111122223333:key/abcd1234-5678-90ab-cdef-000011112222",
            "type": "aws"
          },
          "user_profile_id": "uprof_01SDCCSbTxrXDpWc1phhtcfK"
        }'
```

The body gives the key's ARN and permanently binds the key to one customer's user profile. No Anthropic API key appears, because the request is signed with SigV4. This call invokes the beta Claude API endpoint Create External Key.